Getting back to administrative work after viewing personal account pages takes one link in Claude for Government. Organization owners and tenant administrators who are in the Account portal, the web portal area for a person's own details, usage, and sessions, can look at the bottom of the page. For those two roles, the footer includes a link that returns them to the administrative area, labeled **Switch to admin view**.